Before giving someone access to messages flagged by automated safety monitoring on Claude Platform on AWS, ask whether that principal can be trusted with all of the organization's Safety Cases and flagged messages. A smaller slice, such as the cases of a single workspace or region, is not available to grant. The reason is account scope, which requires `Resource: "*"` for the four Safety Cases API actions: `RevealAccountComplianceReviewCases`, `RevealAccountComplianceReviewNotices`, `RevealAccountComplianceReviewItem`, and `RespondToAccountComplianceReviewCase`.